A data engineer at a logistics firm runs much of her team's heavy computation on NVIDIA hardware, and she wants to know whether NVIDIA itself offers anything for Claude that fits that kind of work, so she is not relying on something a third party put together.

NVIDIA does have a listing. NVIDIA Skills is a plugin in the Claude marketplace, at claude.com/marketplace/plugins/nvidia-skills, and the listing names NVIDIA as its maker. Its description reads "NVIDIA agent skills for accelerated-computing workflows," which matches both of her conditions: the skills come from NVIDIA, and they target accelerated computing.

To look it up, she opens that marketplace address, confirms the "Made by NVIDIA" line, and reads the description to see which workflows the plugin covers first.